`/steward +` followed by a bot's name adds a review bot to the commenters that Claude acts on during a Claude Code watch, which is Claude's ongoing work on your pull request. By default, Claude works on comments from you and from some reviewers. Add only a bot that you trust, by typing its name after the plus sign at the Claude Code prompt:

```text
/steward +my-lint-bot
```